# Troubleshooting: a workload or OAuth app cannot get Anthropic API credentials

**Where to look.** Query the Claude Compliance API at `GET /v1/compliance/activities` for the type `platform_federated_authentication`. This activity records two kinds of attempt. In one, a federated workload identity tries to exchange an OIDC (OpenID Connect) token for Anthropic API credentials. In the other, an OAuth app tries to authenticate with a token from its identity provider.

**Which kind of attempt was it?** Check `event_data.oauth_app_id`. When present, it names the OAuth app that the caller asked to authenticate as, for example `clid_01HXZ4...`. The field is absent when the caller was not authenticating as an OAuth app.

**The activity says "success", but the app has no credentials.** The `status.outcome` field reports whether the token exchange succeeded or was denied. For an OAuth app's attempt, `"success"` means that the app authenticated. It does not mean that credentials were issued.

**The exchange did not succeed.** Read `status.detail`, a human-readable explanation supplied in that case. It may include error text and values copied verbatim from the presented token's header, such as `kid` and `alg`. Treat it as free text supplied by the caller.

**Matching the activity to a specific call.** The optional `request_id` is the Anthropic API request identifier, intended for correlation, for example `req_01HXZ4K7M9P2QR5T8V6W3Y1N0B`. The optional `resources` array lists the resources involved in the exchange, and each entry has a `type` (the kind of resource) and an `id`.

**Fields are missing.** Both `event_data` and `status` are optional and may be null, as may `request_id` and `status.detail`.